A colleague emails `build-report.mjs` to a developer evaluating a Claude-powered sheet-music practice coach, suggesting he save it in the repository to get charts.

He should not run that file. The Claude API skill chooses its full report builder only when `shared/evals/report/build-report.mjs` exists next to `build-report-lite.mjs` in the extracted skill directory, the path shown as "Base directory for this skill" when the skill loads. If it is missing there, the lite builder runs.

The skill directory is the only place to look. The project is never searched for a `build-report.mjs`, one is never copied into the project to run from, and a file of that name from anywhere else stays unexecuted. The reason is that a builder runs unattended every round under the user's standing approval.